An admin who wants to keep Claude Code from consuming too much of a Claude Platform organization's limits can cap its share on the Rate limits page of the Claude Console, since Claude Code usage has separate rate limiting. Setting a monthly spend limit for an individual user is possible in just one workspace. That workspace is the Claude Code workspace, created automatically at the first Claude Code sign-in with a Console account.